Marisol manages a small bakery and has been picking up AI habits from scattered videos and tips passed along by friends. Some of the advice contradicts other advice, and she has no training budget. She wants instruction from the company that makes Claude, without paying for it.

Claude Academy, at academy.claude.com, fits her situation. Its courses, tutorials, and use cases are free, and Anthropic's education team produces them. The stated aim is learning to use AI safely, effectively, and with intention, which matches her wish to trade guesswork for deliberate practice. She can open the site and choose among the three kinds of material: a course, a tutorial, or a use case.